A procurement manager at an accounting network must recommend a model vendor and wants to see how a company serving legal and tax professionals made the same decision. Thomson Reuters selected Claude after extensive evaluation against both automated benchmarks and human expert benchmarks, according to Anthropic's case study.

Its choice to deploy Claude in Amazon Bedrock came from three factors. The first was Anthropic's focus on safety, which aligned with Thomson Reuters' values. The second was that Claude consistently met the company's rigorous standards. The third was the set of enterprise advantages from Amazon Bedrock, which lets Thomson Reuters rapidly test and deploy new Claude models while maintaining strict security standards. The manager can note that two of the factors concern Anthropic and Claude, while the third concerns the AWS service through which Claude is deployed.